**Trace column empty for half of our Claude traffic**

*Our logging wrapper stores the `request-id` response header for every Claude call. It fills in for one service, but the evaluation job that uses the OpenAI SDK leaves the column blank. Is the ID simply not issued there?*

The ID is issued under a different header name. For calls made through Anthropic's OpenAI SDK compatibility layer, the Claude API request ID is carried in `x-request-id`, which is fully supported and takes the place of `request-id`. Change the wrapper so that the OpenAI SDK path reads `x-request-id`, and the evaluation job's rows will record the Claude API request ID for each call.